**From a short answer to an editable file**

A report, a spreadsheet, a presentation, or a piece of research can come back from Claude as a finished, editable file, and the same conversation can also produce a brief chat-style answer to a quick question. This range, from simple replies to complex multi-step work, belongs to the unified Claude experience, which combines chat with Claude Cowork. Pro, Max, and Ultra plans offer it, and Team and Enterprise plans need **Chat and Cowork unified** enabled.